**Decision guide: which SEP-2106 demo tool to study**

SEP-2106, a Model Context Protocol (MCP) proposal created 2026-01-06 and now Final, aligned tool schemas with JSON Schema 2020-12. Three demo tools show the result. They were added to the `everything` server, and can be found on the branch `olaservo/servers@sep-834-json-schema-2020-12` or in the npm package `@olaservo/mcp-server-everything-sep834@1.1.0-sep834.1`.

| Your tool needs to | Demo tool |
| - | - |
| Accept one identifier or another | `find-by-id-or-name` |
| Return a single number | `get-count` |
| Return a list | `get-weather-forecast` |

**The question is about arguments.** Look at `find-by-id-or-name`, which demonstrates flexible input patterns by taking either `id` or `name`. Flexible input does not mean that arguments stop being an object. In the proposal's TypeScript SDK reference implementation, `inputSchema` (the schema for a tool's arguments) still has `type: "object"`, and the change is that it may carry any further JSON Schema properties, compositions like `oneOf` and `anyOf` among them. Clients that predate the proposal may fail to validate an `inputSchema` with keywords beyond `type`, `properties` and `required`.

**The result is one value.** Look at `get-count`. Its `outputSchema` (the schema for the result) is `z.number()`, a primitive type at the root. Its `structuredContent` (the result itself) is simply `42`, with no enclosing object.

**The result is a list.** Look at `get-weather-forecast`, which returns hourly forecasts as a raw array.

Copying either output pattern brings a requirement: a server whose `structuredContent` is an array or a primitive must also emit the serialized JSON in a `TextContent` block for older clients. The current MCP specification is authoritative where it differs from the finalized proposal.